`with_middleware()` on an Anthropic Python SDK client returns a copy of that client. In the copy, the middleware already registered on the client comes first and the added middleware comes last. To add more than one, pass each middleware function as its own argument. In this example, `logging_middleware` precedes `first` and `second`.

```python
client = Anthropic(middleware=[logging_middleware])
client_copy = client.with_middleware(first, second)
```